`more-gohighlevel-tools` is a skill in AI Agents for GoHighLevel, a MakeBox plugin in the Claude plugin marketplace. It reads or changes any part of GoHighLevel other than AI agents, and it shows everything that MakeBox can do there. The skill is meant to be used when no other installed skill fits the request.